Before spending time on a conference talk, a procurement analyst at a manufacturer in Japan checks the background of the company presenting it. For NRI's talk on choosing AI models, she wants to know how long the company has been examining Claude for business use and what standing it has as a seller.

The description of NRI's Code w/ Claude 2026 session makes two claims on these points. It says that NRI assessed Claude's enterprise suitability from the earliest stages. It also says that NRI became one of Japan's first certified Amazon Bedrock resellers. The wording is "one of Japan's first", so the analyst should record NRI as among the earliest certified resellers. Both claims appear as background to NRI's evaluation-first approach, which Yuki Kitamura, General Manager, shares in the session "How NRI picks models with business-task benchmarks: A continuous eval loop for enterprise adoption".